The PR Review Toolkit plugin from Anthropic's `claude-plugins-official` repository lets a user invoke one of its review agents by asking a question that matches that agent's focus area. With the plugin installed, its README says, Claude then triggers the appropriate agent automatically. The README gives these examples:

```
"Can you check if the tests cover all edge cases?"
→ Triggers pr-test-analyzer

"Review the error handling in the API client"
→ Triggers silent-failure-hunter

"I've added documentation - is it accurate?"
→ Triggers comment-analyzer
```